**`i`, `I`, `a`, `A`, `o`, `O`, `v` and `V` in Claude Code's vim editor mode**

These keys leave NORMAL mode in Claude Code's vim editor mode, which you enable via `/config` → Editor mode:

- `i` inserts before the cursor, and `I` inserts at the beginning of the line.
- `a` inserts after the cursor, and `A` inserts at the end of the line.
- `o` opens a line below, and `O` opens a line above.
- `v` starts a character-wise visual selection, and `V` starts a line-wise one.